Zero data retention, abbreviated ZDR, has its own conditions and reports through its own status field for end customers of a platform built on the Claude API. Whether those customers apply through a link you send depends on what Anthropic has told you. If Anthropic said they do, the route is the Verification Portal enrollment link, the same kind of link you create for a user profile so its end customer can reach `portal.anthropic.com`.